**Two things called "proxy" in a Claude Enterprise MCP tunnel deployment**

A Helm deployment of the tunnel stack can involve two proxies, and they face opposite directions.

*The stack's proxy* (`mcp-proxy`) is part of every install. It shares each pod with the tunnel client, and the chart labels both it and those pods `gateway`. It reaches your MCP servers and doesn't authenticate whoever calls it, which means access to the proxy amounts to access to those servers. The chart's NetworkPolicy shuts out all ingress to the pods, provided that the cluster's network plugin enforces NetworkPolicy. Verify that yours does.

*The forward proxy* is your network's own, and its settings are needed only where one exists. Just the connections to Anthropic pass through it. The setup component and the tunnel client each receive its address as `HTTPS_PROXY`, so the value appears twice:

```yaml
setup:
  extraEnv:
    - {name: HTTPS_PROXY, value: "http://proxy.example.corp:3128"}
tunnel:
  client:
    extraEnv:
      - {name: HTTPS_PROXY, value: "http://proxy.example.corp:3128"}
```

The address starts with `http://`. Don't add `HTTP_PROXY`, and skip `NO_PROXY`, which isn't needed. Merge these lines into keys that `values.yaml` already has, such as `tunnel`. The pod spec and the Helm history both record the address, so it should carry no credentials; where the forward proxy demands them, prefer a rule that lets the stack pass without.

The chart's egress policy needs to know about the forward proxy too. If you use that policy, set `networkPolicy.egress.anthropic` to the forward proxy's port and IP ranges, for example `{port: 3128, cidrs: [10.20.0.15/32]}`. If you don't, leave `networkPolicy` out of these values.